**Q: Can Claude Code have a second agent look over my session and point out what I've overlooked?**

Yes. Claude Code 2.1.287 added "You should know", a built-in mod. Mods arrived in that same release and let plugins modify deeper behavior of Claude Code. In this one, a side agent watches your back and flags things that you or Claude might miss. You turn it on with this command:

```
/plugin enable cc-plugin-you-should-know@builtin
```

There is a condition on where it works: it is for first-party sessions with telemetry on. If your telemetry is off, or your session isn't first-party, it falls outside that stated condition.